**Status 404 alone is not enough to trigger a replay**

An error handler that resends the whole conversation on any 404 from the Claude Messages API would also fire when the request named an unknown model, a problem unrelated to threads. The handler should look at the error code first. When the API is unable to continue a message thread (beta), it answers the continue request with a 404, offers no explanation of the cause, and marks the error this way:

```
error.details.error_code: "thread_not_found"
```